**Why can't I key everything on `event.id`?**

*Every Claude Managed Agents event I've handled in Python had an `id`. My preview dictionary uses `event.id` for all three preview-related events and it isn't working.*

Preview events in Claude Managed Agents (beta) have no `id` of their own. They carry only the ID of the event they preview, and it sits in a different attribute for each type:

| Event type | Key in Python |
| --- | --- |
| `event_start` | `event.event.id` |
| `event_delta` | `event.event_id` |
| buffered `agent.message` | `event.id` |

All three hold the same value for a given message, which is how the live preview is matched to the final record. On `event_start`, the type of the upcoming event, such as `agent.message`, is available as `event.event.type`.